**Q: Python MCP client: how do I read a skill's actual content, and how do I see what's in its templates folder?**

The illustrative client-side Python wrappers in SEP-2640, the MCP Skills Extension proposal (created 2026-04-23), include one helper for each job:

```python
content = await client.read_skill_uri(
    "skill://acme/billing/refunds/SKILL.md")
entries = await client.read_directory(
    "skill://pdf-processing/templates")
```

`read_skill_uri` wraps the ordinary `resources/read` method. It works regardless of enumeration, so the skill doesn't need to have appeared in a `skills/list` result. `read_directory` wraps `resources/directory/read`, which lists the direct children of a directory resource, here the `templates` directory of the `pdf-processing` skill. That second method is optional and is available only on servers that declare the `directoryRead` capability setting. Both names are examples from the proposal's non-normative SDK guidance.